**The `ask` setting and MCP App widgets**

When an organization's settings in Claude Desktop on 3P set a tool to `ask`, the setting also governs calls from the MCP App (interactive widget) of a local MCP server that the user added. Claude Desktop 20.3155.0 or later asks the user about each such call. If the user doesn't allow the call within 45 seconds, the app refuses it. Versions earlier than 20.3155.0 show no question at all and refuse the call directly.